**Q: I asked Claude to "write a short story about a character who discovers a hidden talent" and it wasn't what I pictured at all. Surely that request is clear enough?**

The request reads clearly, but it leaves almost every decision open. From that one sentence Claude could go in countless directions: it might write 200 words or 2,000 words, it could focus on one character or introduce five, and the structure of the story could vary wildly.

Adding specific guidelines shapes the output to match your needs much more closely. For example:

```text
Write a short story about a character who discovers a hidden talent.

Guidelines:
1. Keep under 1,000 words
2. Include a clear action that reveals the character's talent
3. Include at least one supporting character
```

This version tells Claude what you expect for length, structure and cast.